Every night, a city permits office lets a Claude Fable 5.1 agent operate a legacy records application through Microsoft Foundry. The contractor who maintains it plans to adopt Claude Fable 5.2 next quarter and would like to avoid changing the model and the screen-control code on the same day.

Claude Fable 5.1 accepts computer use in two forms: the `computer_toolset_20260801` toolset, and the earlier `computer_20251124` tool sent with the `computer-use-2025-11-24` beta header. The agent uses the earlier one. Since its current model takes both, the contractor can migrate to the toolset first and change models afterward.

The migration can't be skipped on this platform. Claude Fable 5.2 and Claude Mythos 5.2 return a 400 `invalid_request_error` for a request that declares `computer_20251124`. Amazon Bedrock is the single exception, where both models also accept the earlier tool.